**Troubleshooting: a self-hosted sandbox worker can read work items but cannot poll**

*Symptom.* On Claude Platform on AWS, the IAM principal behind a self-hosted sandbox worker can call `GET /v1/environments/{id}/work/stats` and `GET /v1/environments/{id}/work/{work_id}`, but it isn't authorized for `GET /v1/environments/{id}/work/poll`. Its policy allows `aws-external-anthropic:Get*` and `aws-external-anthropic:List*`.

*Cause.* The `Get*` pattern picks up `GetEnvironment`, which authorizes four reads: the environment itself (`GET /v1/environments/{id}`), its `/work` listing, one `/work/{work_id}` item, and `/work/stats`. Polling is mapped elsewhere, to `ProcessEnvironmentWork`. That same action governs posting results with `POST /v1/environments/{id}/work/{work_id}` and the `POST` calls to the item's `/ack`, `/heartbeat`, and `/stop` sub-routes, so the worker lacks those too.

*A fix that does not work.* Allowing `Create*`, `Update*`, `Delete*`, or `Archive*` changes nothing for the worker, because none of these wildcards matches `ProcessEnvironmentWork`.

*Fix.* Grant the action by name:

```text
aws-external-anthropic:ProcessEnvironmentWork
```

Alternatively, attach the `AnthropicSelfHostedEnvironmentAccess` managed policy, which contains it. Limit the grant to principals that actually run self-hosted environment workers. A dashboard that only displays the four reads listed above needs `GetEnvironment` and has no use for the worker action.

*The reverse problem.* The same wildcard gap appears in deny policies. A principal denied those four wildcard patterns can still process work if another statement allows it, and a deny on `Delete*` leaves `ArchiveEnvironment` open. Closing all writes under `/v1/environments` takes a deny on `CreateEnvironment`, `UpdateEnvironment`, `ArchiveEnvironment`, `DeleteEnvironment`, and `ProcessEnvironmentWork`.